**Does Claude Academy have anything for teachers who want to make differentiated materials with AI?**

Yes. The Claude Academy course "AI Fluency for K-12 Educators" includes a lesson called "Creating high quality AI outputs in your teaching practice." It builds two skills. The first is Description, which means communicating what you want clearly enough that the AI can act on it. In this lesson you use it to guide AI in creating differentiated instructional materials. The second is Discernment, which means judging what the AI gives back. You practice evaluating AI-generated materials on three counts: accuracy, reading level, and alignment to your learning objectives. By the end, you should be able to both direct the drafting and check the draft.